`/privacy-legal:policy-monitor` is the command that runs the policy-monitor skill of the privacy-legal plugin in anthropics/claude-for-legal. Its argument selects the mode. Given no argument, or given `--sweep`, it runs sweep mode (also called crawl mode), which looks through saved outputs for drift from the privacy policy. Given a description of a proposed new practice, it runs direct query mode.

```
/privacy-legal:policy-monitor
/privacy-legal:policy-monitor "We want to start using behavioral data to personalize onboarding emails"
```

The first line starts a sweep, and the second asks about one planned practice.